A technical writer reopens yesterday's Claude Code session and sees `Resumed from a summary to save usage`. She had spent hours settling exact wording in that conversation and would prefer that future sessions come back whole.

The message means Claude Code compacted the session she resumed, so Claude now works from a summary. The `idleCompaction` setting governs this automatic summary on resume as well as idle compaction, the summarizing of a long conversation left unattended. One value in `settings.json` turns off both:

```json
{
  "idleCompaction": false
}
```

With `false`, Claude Code doesn't compact while her session is idle or automatically on resume. The default is `true`, any settings file can hold the key, and it requires Claude Code v2.1.290 or later.